Amazon stores the data and Amazon reviews Safety Cases for one group of a platform's end customers on Amazon Bedrock: those who are not eligible for Enterprise Frontier Safeguards (EFS). Eligible end customers are handled differently, since their data goes to an S3 bucket held by the platform or by the customer, and that holder does the reviewing.